**What happens when a slow reader consumes Claude Code's stream**

Suppose a script pipes the output of Claude Code into a program that handles each line slowly, so events are still queued when the run finishes. Claude Code does not quit at once in that case. A `claude -p` run (the CLI's non-interactive mode) that is streaming its output waits for the queued lines to drain, and the limit on that wait before exiting is 30 seconds.